Having changed a setting, a school district's IT coordinator wants proof that staff without Claude accounts can no longer run up the district's bill by messaging Claude privately in Slack.

The test in Claude Tag is to have a member who hasn't connected a Claude account send Claude a DM. The reply depends on which control was used:

* With **Allow direct messages** off, Claude answers "Your Claude admin has disabled sending direct messages to Claude."
* With the restriction toggle on, or with the workspace's **Enable Claude Tag in this workspace** switch off (**Respond in all channels** or **Respond in channels** for a workspace that follows the **Slack** page), Claude answers with a prompt to connect a Claude account.

In both cases nothing bills to the organization. The tester has to be someone who hasn't connected an account, since a connected member's DM runs on their own account.